A family-owned distributor has hired a boutique adviser to find a buyer. The associate on the deal needs a page that describes the business without naming it, a full confidential document for serious bidders, and company profiles for a pitch book.

The investment-banking plugin in Anthropic's Claude for Financial Services drafts these materials:

- teaser (`/teaser`): anonymous one-page company teasers
- cim-builder (`/cim`): drafts Confidential Information Memorandums (CIMs)
- strip-profile (`/one-pager`): one-page company profiles for pitch books

The profile skill is easy to miss because its command, `/one-pager`, differs from its name. Two further skills have no slash commands: pitch-deck populates pitch deck templates with data, and datapack-builder builds data packs from CIMs and filings. The repository says that the user is responsible for verifying outputs.